**What does `content: null` on a compaction block tell me?**

*Reading logs from a data-cleanup agent on Claude Sonnet 5.5 with several `tools`. One response has a `compaction` block with null content. Does that mean the history was too short to need a summary?*

It means summarization was attempted and no summary came out. Threshold compaction, the Messages API beta that condenses older context once input tokens hit your trigger, runs an internal summarization step. With `tools` in the request, the requested model (Claude Sonnet 5.5 here) occasionally calls a tool during that step instead of writing text. Keep your full history in that case. In the Python SDK, test before replacing anything:

```python
block = next((b for b in response.content if b.type == "compaction"), None)
has_summary = block is not None and block.content is not None
```